**Who could first let Claude Code approve its own actions**

Claude Team users were the first to get a Claude Code mode where Claude decides on permissions under safeguards. On March 24, 2026 they received it as a research preview, while Enterprise and API users were told the rollout would reach them in the days that followed. Both Claude Sonnet 4.6 and Opus 4.6 were supported. The feature that Anthropic released this way is auto mode.